Different directories often need different environment variables, toolchains, or setup steps, and tools such as direnv exist to manage a per-directory environment. To get that behavior in Claude Code when Claude moves between directories with a shell command like `cd` in the main conversation, use the `CwdChanged` hook event. For direnv-style tools, combine it with the `FileChanged` hook, which is its companion event for this purpose.